# Briefing: Optional Arguments and Limits of `anthropic_beta_agent`

**Subject.** `anthropic_beta_agent` is the resource in the Anthropic Terraform provider that defines a Claude Managed Agents agent. This briefing covers what can be set beyond the required `model` and `name`.

**The optional set.** The resource accepts `description`, `system` (the system prompt) and `metadata`; `tools`, `skills` and `mcp_servers`; `multiagent` for multiagent orchestration; `execution_identity`; and `betas` and `deletion_protection`.

**Numeric limits.**

- `tools` lists the tool configurations available to the agent. The maximum is 256 tools, and that total spans every toolset.
- `mcp_servers` lists the MCP servers that the agent connects to and accepts up to 20 entries.
- `metadata` is a map of arbitrary key-value strings. It holds at most 16 pairs, with a 64-character limit on keys and a 512-character limit on values.

**A dependency between two arguments.** `mcp_servers` cannot be filled in without `tools`. Server names must not repeat within the array, and every listed server needs an `mcp_toolset` in `tools` that references it. A server with no such reference is rejected.

**Who the agent runs as.** `execution_identity` determines the execution principal for the agent's runs. No value is needed to get the default: it is stored when the argument is absent, when null is sent, and when `{"type": "service_account"}` is sent.